**Hi, I'm new to all of this and my manager asked me to put money on our team's Claude Console account so we can try the Claude API. What will I be asked for, and in what order?**

What you're adding is called usage credits, and the process goes in this order:

1. Fill out additional information about your organization and your use case.
2. Enter your payment details.
3. Fund the account.

The questions about your organization and use case come before payment, so it helps to have those answers ready. Once the credits are purchased, your team can use the Claude API and Workbench.